**Q: What's the pip route for installing tau2-bench? A colleague got a big red error block partway through and wasn't sure whether it had worked.**

The τ-bench setup guide for Anthropic's Picking the Right Model workshop installs Sierra's tau2-bench benchmark in a fresh virtualenv, so that tau2's pinned dependencies don't conflict with whatever is in your global Python:

```bash
git clone https://github.com/sierra-research/tau2-bench
cd tau2-bench
python3 -m venv .venv
source .venv/bin/activate
pip install -e .
```

As for your colleague's error, pip may print a red `ERROR: pip's dependency resolver...` block about unrelated packages. The guide says to ignore it on one condition: the last line of the output must read `Successfully installed ... tau2-1.0.0`. If that line is there, the install succeeded.